**Q: Our team has built RTMS pipelines for meetings. How different is it for Zoom Contact Center Voice?**

The events differ, but the transport doesn't. The `zoom-rtms` skill in the partner-built Zoom plugin for Claude explains that Zoom Contact Center (ZCC) Voice has its own RTMS/ZCC Voice event family, with product-specific stream/session identifiers, rather than the familiar start/stop webhooks that meetings, webinars, and Video SDK sessions use. Its app type is listed as a Contact Center or approved RTMS integration. After the connection is made, though, the core signaling/media socket model of Zoom Realtime Media Streams (RTMS) is shared across products. The skill's advice is to treat Contact Center Voice as the same transport model with product-specific event payloads.